An accounts payable clerk, Marcus, noticed something odd at the Claude Code prompt. His custom skill, a folder with a `SKILL.md` instruction file, said to flag invoices over `$5,000`. When he selected the skill with `/` and typed several words after it, one of those words turned up where the `$5` had been.

The cause is that Claude Code and Claude Desktop on third-party (3P) can both treat the `$5` in `$5,000` as an argument placeholder when the amount appears below the frontmatter, the YAML block at the top of the file. The `$5` can become a word that someone types after selecting the skill with `/`, either in the app's message box or at the Claude Code prompt.

Marcus can fix the line by writing `\$5,000`, since both products remove the backslash, or `USD 5,000`. The backslash stays out of the `description` field.